**Where does a project-artifact page's URL come from? How do refreshes find it?**

The server mints artifact URLs. After the first publish of a status page, Anthropic's project-artifact plugin records the URL it was given, and that record is what makes later refreshes land on the same address. Since the address holds steady across refreshes, the plugin's README suggests bookmarking it or adding it to your team's hub so that other people can find the page.